A developer using Converse on Amazon Bedrock (`bedrock-runtime`) may want to give Claude a new system instruction after several turns have passed. That call belongs on the InvokeModel API, with a model that supports mid-conversation system messages; only select models do, and Claude Sonnet 5 does not. For system instructions that are not added mid-conversation, the developer can stay on the Converse API and pass them in its top-level `system` parameter.